**What counts as proof in the `preserved-thinking-migration` workflow? A suspicious-looking line of code?**

A suspicious line is only a candidate. In `/claude-api preserved-thinking-migration`, the evidence is the Claude API's own response. The workflow first finds which edits your harness makes to content it already sent. It then proves from the response that an edit really breaks thinking on a preserved-thinking model such as Claude Fable 5.1, where a replayed `thinking` block must match the conversation in its `signature`. Edits are fixed one at a time, and each fix is proved the same way, by what the API returns afterward.